A recruiter is rewriting a job description that still opens with "writes code daily," and she wants to know what the central duty of a software engineer is expected to be. Anthropic's 2026 Agentic Coding Trends Report predicts a move "from implementer to orchestrator." An implementer writes the code personally; an orchestrator directs AI agents that write it.

The report gives the primary human role four parts: orchestrating AI agents that write code, evaluating their output, providing strategic direction, and ensuring the system solves the right problems for the right stakeholders. It acknowledges that building software used to mean primarily writing code, although engineering roles always involved many other skills. If the recruiter follows Anthropic's forecast, those four parts become the lead responsibilities in her posting.